An RBAC (role-based access control) Role's ID, name, built-in or custom status, creation time and last update time can all be read in Terraform. These five values correspond to the attributes `id`, `display_name`, `source`, `created_at` and `updated_at`, each of them read-only. The Anthropic Terraform provider exposes them through its data source named `anthropic_rbac_role`, which finds the role from the required `rbac_role_id` argument.